**Controlling Cowork and Claude Code access in Claude Desktop**

Access to Cowork in Claude Desktop is controlled by a policy whose name doesn't mention Cowork: `secureVmFeaturesEnabled`. Access to Claude Code in the desktop app has a separate switch, `isClaudeCodeForDesktopEnabled`. Each is a Boolean with true as its default, so both features are enabled by policy until an administrator on a Team or Enterprise plan sets the matching key to false.